The contact-research skill in the partner-built Common Room plugin (anthropics/knowledge-work-plugins) has a separate rule for sparse data. Its example is a record with only name, title, email and tags, where `sparkSummary` (the property holding Common Room's Spark research on the person) is null. The instruction to Claude is "Don't fill the template." Claude is to show only what was returned, list what is missing, and add any web findings on the person's name and company.